**Part of our stack reaches Claude on AWS and part on Google Cloud. Where are message threads offered, and do I need Managed Agents for them?**

Message threads are in beta on four platforms: the Claude API, Claude Platform on AWS, Claude Models on Google Cloud (Anthropic managed) and Microsoft Foundry. Match your setups against those exact offerings.

As for Managed Agents, the similar name is misleading. A message thread is a Messages API feature, which you use by adding the `thread` parameter and the `message-threads-2026-08-12` beta header to a Messages request so that later turns send only new messages. Session threads in Claude Managed Agents are a different feature.